**Troubleshooting: Claude's due-diligence memo is thin or finds no contradictions**

**Symptom.** You asked Claude Opus 5.5 to evaluate a biotech company. The memo reads normally, but its trial-design analysis has little substance, or it reports no conflict between the filings and management's guidance.

**What to check first.** A document may have been left out of the upload, and an absent filing gives no warning. Opus 5.5 catches contradictions between documents, such as a 10-K risk factor that clashes with the revenue assumptions in a 10-Q, or an undisclosed regulatory requirement that shifts a timeline. Findings of that kind appear only when the documents involved are in context at the same time.

| Missing document | Effect on the memo |
|---|---|
| Clinical trial protocol | The trial-design analysis has nothing supporting it. |
| 10-Q (quarterly report) | Nothing is present to contradict the guidance in the 10-K (annual report). |

**Fix.** Compare your attachments with the required set of five, all as PDFs:

- 10-K
- 10-Q
- proxy
- clinical trial protocol
- patent filings

Attach the whole set in a single message and then send the prompt. Complete the set before you spend time rewording the request, since the material Claude reads determines most of what it produces.

**An alternative to uploading.** When the filings are stored on your computer, gather them in one folder and let the Claude Desktop app read them there directly. Individual uploads are then unnecessary.